# Four workloads, four verdicts on `fallbacks`

A platform team sorted its Claude API workloads to see where server-side fallback, the beta that retries a classifier-refused request on another model, would fit.

**Chat assistant with async tools: `"default"`.** The team has no per-model settings to impose, so it lets the refusal's category choose one model under routing that Anthropic maintains and can change. Default routing passes over models without async tools support, and it drops a model that would resize an uploaded image marked `"oversized_image": "error"`. This mode needs `server-side-fallback-2026-07-01`, because `server-side-fallback-2026-06-01` rejects it with a 400 error.

**Report writer with tuned settings: a list.** Up to three named models run in order, each with its own settings, on either beta. The price is strictness. If the request uses async tools, all listed models must support them. Images flagged as above are checked up front against each listed model, with an error whose target size suits every one.

**Streaming agent on the tool runner: change first.** The tool runner works with `fallbacks` when it doesn't stream, but a stream can fail after a fallback. The agent's structured outputs parser also has to take the last `text` block, since a mid-stream refusal can leave partial JSON ahead of the `fallback` block. Its client has client-side fallback middleware, which makes the SDK raise an error, so it needs a client with no middleware.

**Overnight classification: no.** Batch processing doesn't accept the field. Neither does token counting, so its estimates use each model's ID.